# Code review: a script that promotes a User in a Workspace

A teammate submitted this curl call to the Claude API's beta Update Workspace Member endpoint, intending to make a User a workspace admin:

```bash
curl https://api.anthropic.com/v1/organizations/workspaces/$USER_ID/members/$WORKSPACE_ID \
    -H 'Authorization: Bearer $ANTHROPIC_API_KEY' \
    -d '{"workspace_role": "workspace_admin"}'
```

**The IDs are swapped.** The route is POST `/v1/organizations/workspaces/{workspace_id}/members/{user_id}`. The string after `workspaces/` is `workspace_id`, the ID of the Workspace, and the string after `members/` is `user_id`, the ID of the User. The draft has them in the opposite order.

**The key is never expanded.** Sending the key as a Bearer token in `Authorization` is the approach in Anthropic's reference example, so that part is right. Single quotes, however, make the shell pass the literal text `$ANTHROPIC_API_KEY`. Use double quotes around that header.

**The content type is missing.** The body is JSON, and the reference example labels it with `Content-Type: application/json`. Please add that header.

**The version header is a suggestion, not a blocker.** This endpoint accepts `anthropic-version` as an optional string header, so leaving it out is allowed. The reference example sends `2026-10-21`, and the corrected call below does the same.

```bash
curl https://api.anthropic.com/v1/organizations/workspaces/$WORKSPACE_ID/members/$USER_ID \
    -H 'Content-Type: application/json' \
    -H 'anthropic-version: 2026-10-21' \
    -H "Authorization: Bearer $ANTHROPIC_API_KEY" \
    -d '{"workspace_role": "workspace_admin"}'
```

The body needed no change, since `workspace_role` set to `"workspace_admin"` is what makes the User a workspace admin.